**After copying a model ID: learning how versioning works**

A developer at a verified organization can look up that Claude Mythos 5.1 is `global.anthropic.claude-mythos-5-1` on Amazon Bedrock (bedrock-runtime) and `claude-mythos-5-1` on Google Cloud, whether Google managed or Anthropic managed. Knowing the string is a separate matter from knowing how pinned snapshots work or how aliases work for Claude models. All three topics (pinned snapshots, aliases and model IDs) are described in one place, https://platform.claude.com/docs/en/about-claude/models/model-ids-and-versions, which is the Claude Platform page called "Model IDs and versioning".